**My alerting script knows the event ID where things went wrong. Can it produce a Console link that lands right there?**

It can. Take the Claude Console URL of the Claude Managed Agents (beta) session and append this query string, replacing the placeholder with your event's ID:

```
?event={event_id}
```

Whoever follows the link gets the session viewer opened at that specific event instead of having to hunt for it. One limit applies: the session viewer is accessible only to Developers and Admins, so send these links to people who hold one of those roles.